**Describing a prompt template that an MCP server offers**

To advertise a prompt or prompt template, a Model Context Protocol (MCP) server on specification 2026-07-28 needs nothing more than a `name` string. It can enrich the entry with a `title`, a `description` of what the prompt provides, an `arguments` array of `PromptArgument` items for templating, an `icons` array of `Icon` items, and a `_meta` value of type `MetaObject`, none of which is mandatory. The object with these fields is the `Prompt` type.

```json
{
  "name": "code_review",
  "title": "Request Code Review",
  "arguments": [{ "name": "code", "required": true }]
}
```